The worker in a Claude Managed Agents self-hosted sandbox (beta) can serve custom tools that you define yourself, in addition to running the agent's tool calls. Those custom tools can include the tools of an MCP server that lives inside your network. Wrapping such a server as custom tools lets you skip MCP tunnels, the mechanism that controls how Anthropic reaches MCP servers in your network. Tool inputs and outputs still flow to Managed Agents on Anthropic's side so that Claude can decide what to do next.